An open-source maintainer publishes a starter template for agents that call a tool, reason about the output and call another. Its sample is a houseplant-care bot. In the FAQ draft, a contributor has written that the mid-loop reasoning "can't be combined with zero data retention," and the maintainer wants to check that sentence before merging.

The sentence is wrong. The mid-loop reasoning is interleaved thinking, and it is eligible for zero data retention on the `/v1/messages` endpoint. A workload that needs zero data retention can therefore use the feature there.

One caveat belongs in the corrected entry: restrictions apply to Covered Models. A fair rewrite reads, "Interleaved thinking on `/v1/messages` is eligible for zero data retention, with restrictions for Covered Models." Dropping the last clause would overstate the eligibility.